Cache write and cache read multipliers in Claude prompt caching express the price of storing or reusing a prefix relative to base input: 1.25x for a 5-minute write, 2x for a 1-hour write, and a model-dependent fraction for a read. They are not the last word on a bill. Other pricing modifiers remain in force and stack with them, including the Batch API discount, long context pricing and data residency.